# Worked example: handling one credential with the Claude API's beta Vaults API

A developer has a vault, identified in paths as `{vault_id}`, and wants to manage an MCP OAuth credential in it through the Claude API's beta Vaults API. Each step gives the method and path of the call.

**1. Add the credential.** Creation is a POST to the vault's credentials path.

```
POST /v1/vaults/{vault_id}/credentials
```

**2. See what the vault holds.** Switching the method to GET on that path lists the vault's credentials.

```
GET /v1/vaults/{vault_id}/credentials
```

**3. Look at the one credential.** Adding `{credential_id}` narrows the request to a single credential, which GET retrieves.

```
GET /v1/vaults/{vault_id}/credentials/{credential_id}
```

**4. Validate it.** Because this is an MCP OAuth credential, the developer can call the validation endpoint, a POST whose last segment is `mcp_oauth_validate`.

```
POST /v1/vaults/{vault_id}/credentials/{credential_id}/mcp_oauth_validate
```

**5. Change it.** The update goes to the same path as step 3, this time with POST.

```
POST /v1/vaults/{vault_id}/credentials/{credential_id}
```

**6. Archive or delete it.** The API offers these as two separate operations. The first call archives the credential and the second deletes it.

```
POST   /v1/vaults/{vault_id}/credentials/{credential_id}/archive
DELETE /v1/vaults/{vault_id}/credentials/{credential_id}
```

All seven calls include `{vault_id}`, since each credential is addressed through its vault. Creating and listing need nothing more, while retrieving, validating, updating, archiving and deleting also need `{credential_id}`.